To understand how an internal system is architected, locate its repos or get an overview, a user needs material from both code and documentation spread across the organization. Collecting that architectural context is the job of one of the six skills in the Glean plugin for Claude, the one named codebase-context.